To tell a podcast show-notes agent that this week's episode has a sponsor, one developer copies the agent's entire founding prompt, adds a line at the bottom, and sends the whole block mid-session. She assumes anything left out would be erased.

The copying is unnecessary in Claude Managed Agents (beta). A `system.message` event, which carries system-level context into a session on a model that supports it, is additive. The server appends the event's content to the session's system context as a `role: "system"` turn. The top-level system prompt, set by the `system` field on the agent definition, is not replaced. Only the new line needs to travel, as in this Python SDK call:

```python
client.beta.sessions.events.send(
    session.id,
    events=[
        {
            "type": "system.message",
            "content": [
                {"type": "text", "text": "Mention this week's sponsor in the notes."},
            ],
        },
    ],
)
```

The appended line applies to the accompanying turn and every turn after it.